**Q: `claude-code-plugins` is reserved in Claude Code, but can't I just swap the hyphens for dots and use `claude.code.plugins`?**

Not on Claude Code v2.1.280 or later. From that version, a plugin marketplace name counts as another spelling of a reserved name when it differs only by a trailing dot, or by a symbol other than an underscore in place of a hyphen. So `claude.code.plugins` counts as `claude-code-plugins`. Adding such a marketplace fails with `is another spelling of "<reserved>", a reserved marketplace name`, where `<reserved>` is the name it matched. A marketplace already registered under one of these spellings stops loading, so an existing registration doesn't get around the check.